# The Zoom Meeting SDK Skill for macOS

The GitHub repository anthropics/knowledge-work-plugins contains a partner-built Zoom plugin, a Claude plugin for planning, building and debugging Zoom integrations. One of its skills is `zoom-meeting-sdk-macos`, defined at `partner-built/zoom-plugin/skills/meeting-sdk/macos/SKILL.md`. Its purpose is building native macOS apps that have Zoom meeting capabilities embedded in them through the Zoom Meeting SDK.

The skill file opens with frontmatter, a block of metadata that holds the name, a description, an invocation setting and a list of triggers:

```yaml
---
name: zoom-meeting-sdk-macos
description: |
  Zoom Meeting SDK for macOS native apps. Use when embedding Zoom meetings in macOS with
  default/custom UI, PKCE + SDK auth, host start/join flows, and desktop meeting feature controllers.
user-invocable: false
triggers:
  - "meeting sdk macos"
  - "zoom macos sdk"
  - "mac sdk meeting"
  - "mac custom ui"
  - "mac default ui"
  - "join meeting mac"
  - "start meeting mac"
---
```

Four areas of work are named in the description. The first is the meeting interface, which can be the default UI or a custom one. The second is authentication, which the skill describes as PKCE together with SDK auth. Flows for starting a meeting as host and for joining one make up the third area, and desktop meeting feature controllers are the fourth.

The `user-invocable` field is set to `false`. Seven trigger phrases follow it. Three of them name the SDK and the platform in general terms, two name the interface options ("mac custom ui" and "mac default ui"), and two name the meeting actions ("join meeting mac" and "start meeting mac").